**What should I actually type to get a competitive teardown out of Claude Cowork?**

Point Claude at the folder holding your product files, then paste this prompt, replacing Acme and Northwind with your own competitors:

```text
Build a competitive teardown of Acme and Northwind against us. Browse their product, docs, changelog, pricing page, and recent reviews, and produce a feature and positioning matrix. Call out where we clearly win, where we're exposed, and everything they shipped last quarter that we haven't answered.
```

The prompt names specific products, lists what to browse, defines the output as a matrix, and asks for three call-outs: clear wins, exposures and unanswered releases. It works whether or not the Product Management plugin is installed.